# Code review: adding a Prettier hook for Claude Code

**Change under review.** A pull request adds this to `.claude/settings.json`:

```json
{
  "hooks": {
    "PostToolUse": [
      {
        "matcher": "Edit|Write",
        "hooks": [
          {
            "type": "command",
            "command": "file=$(jq -r '.tool_input.file_path') && npx prettier --write -- \"$file\""
          }
        ]
      }
    ]
  }
}
```

It defines a hook, a command that Claude Code runs on a given event, so that Prettier formats the files Claude changes.

**Event: correct.** `PostToolUse` runs once a tool call has completed, which is the right timing for auto-formatting and also for logging. Its counterpart `PreToolUse` runs before the call and is meant for blocking dangerous operations, so it would be the wrong pick for this job.

**Matcher: correct.** The matcher selects the tools that trigger the hook. `"Edit|Write"` covers Claude's Edit tool and its Write tool, the standard setup for this formatter hook, which is the most common hook there is.

**Dependency: please mention it in the description.** The command pulls the file path out with `jq`, so the hook needs `jq` in order to work.

**Scope: intended, and worth announcing.** Because `.claude/settings.json` holds project-level hooks and this change checks it into the repo, the whole team will get the hook automatically.

**Verification: requested before merge.** Have Claude edit a file and confirm that the result was reformatted.